**From an empty folder to `weather.py` on Windows**

A Python Model Context Protocol (MCP) server needs a project directory, an activated virtual environment, the MCP SDK as a dependency, and a file to hold the server code. On Windows, `uv` and PowerShell produce all four:

```powershell
uv init weather
cd weather
uv venv
.venv\Scripts\activate
uv add mcp[cli]
new-item weather.py
```

For macOS and Linux, activation is `source .venv/bin/activate`, the package name is quoted as `uv add "mcp[cli]"`, and `touch weather.py` makes the file. In both cases the dependency that supplies the SDK is `mcp[cli]`.